**Showing "tokens generated" under a streamed answer**

*UI developer:* After Claude finishes streaming in my PHP app, I want a small footer with the number of tokens it produced. I guessed `output_tokens`. What's the right way in the Anthropic PHP SDK?

*Answer:* The property is camelCase: `outputTokens`, under `usage` on the final message. To get that message, run the events through `MessageAccumulator` (from `Anthropic\Lib\Streaming`), which builds the full message including usage.

```php
$accumulator = MessageAccumulator::forMessages();
foreach ($stream as $event) {
    $accumulator->accumulate($event);
}
if (!$accumulator->isComplete()) {
    throw new RuntimeException('The stream ended early');
}

$message = $accumulator->message();
echo $message->usage->outputTokens, "\n";
```

Streams from `->beta->messages` take `forBetaMessages()` in the first line.